When a step in replacing a Claude Enterprise MCP tunnel's certificate authority (CA) has nothing specific to Argo CD or `kubectl apply`, the Helm instructions are the ones to follow. Choosing the procedure is also settled for some installs: any tunnel installed through `kubectl apply` or Kustomize takes the Helm steps of the procedure that replaces the CA of your server certificate.